Choosing a version of the Claude Platform web fetch tool starts from the capability needed. Response inclusion control for agentic workflows was added in the newest of the four versions, `web_fetch_20260318`, which also supports dynamic filtering (Claude filtering fetched pages with code to save context). Cache bypass together with dynamic filtering points to `web_fetch_20260309`. Dynamic filtering alone is what `web_fetch_20260209` offers, and plain retrieval without filtering is `web_fetch_20250910`. The version string goes in the tool's `type` field:

```json
{"type": "web_fetch_20260318", "name": "web_fetch"}
```